**When I read old messages with the Python Agent SDK, how can I link a subagent's message to the call that launched the subagent?**

Look at `parent_tool_use_id` on the `SessionMessage` objects that `get_session_messages()` returns. For a subagent message, it holds the id of the `Agent` tool-use block that spawned the subagent. Its type is `str | None`.

Be careful about reading too much into `None`. Main-session messages have `None` there, and so do messages from older sessions, so an empty value in an older session doesn't establish that the message came from the main session.

```python
from claude_agent_sdk import get_session_messages

for msg in get_session_messages("550e8400-e29b-41d4-a716-446655440000"):
    if msg.parent_tool_use_id is not None:
        print(msg.uuid, "spawned by", msg.parent_tool_use_id)
```